# Switching a Python Pod from STS Tokens to an EKS Projected Token

A Python service on EKS can authenticate to the Claude API through Workload Identity Federation (WIF) in two ways: by calling AWS STS `GetWebIdentityToken`, which is the recommended path, or by reading a token that Kubernetes projects into the pod. The second option skips the STS call but works only inside a pod. Moving to it involves three changes.

**1. Project the right token.** Add a `serviceAccountToken` projection with `audience: https://api.anthropic.com`. Do not reuse the default token from IAM roles for service accounts (IRSA): its audience is `sts.amazonaws.com`, and an `aud` that disagrees with the federation rule is the most common EKS-side cause of a failed exchange.

**2. Register the cluster as the issuer.** The projected token is signed by the cluster's OIDC issuer, so each cluster needs a federation issuer of its own. Copy the token's `iss` claim (`https://oidc.eks.us-west-2.amazonaws.com/id/...`) into `issuer_url` exactly. EKS exposes a public JWKS endpoint, so set `"jwks": {"type": "discovery"}`. The federation rule then matches the Kubernetes `sub` claim.

**3. Replace the token provider.** Pass an `IdentityTokenFile` where the STS function was:

```python
import os

import anthropic
from anthropic import IdentityTokenFile, WorkloadIdentityCredentials

client = anthropic.Anthropic(
    credentials=WorkloadIdentityCredentials(
        identity_token_provider=IdentityTokenFile(
            os.environ["ANTHROPIC_IDENTITY_TOKEN_FILE"]
        ),
        federation_rule_id=os.environ["ANTHROPIC_FEDERATION_RULE_ID"],
        organization_id=os.environ["ANTHROPIC_ORGANIZATION_ID"],
        service_account_id=os.environ["ANTHROPIC_SERVICE_ACCOUNT_ID"],
        workspace_id=os.environ.get("ANTHROPIC_WORKSPACE_ID"),
    ),
)
```

The four ID arguments keep the same form on both paths, with the workspace read through `os.environ.get(...)`; make sure the rule ID names the EKS rule. The SDK reads the file, for example `/var/run/secrets/anthropic.com/token`, and handles exchange and refresh. Calls to `client.messages.create(...)` need no edits.